# Subsession (Breakout Room) Callbacks in the Zoom Video SDK for Windows

An app built on the Zoom Video SDK for Windows receives events by implementing `IZoomVideoSDKDelegate`, a C++ interface of callback methods. The SDK calls breakout rooms *subsessions*. The delegate methods reference in the partner-built Zoom plugin (GitHub repository `anthropics/knowledge-work-plugins`) counts subsessions among the additions that enlarged the callback list in SDK v2.4.x. Several of these callbacks can be studied in three pairs.

**Privileges.** The user's role in subsessions is reported by two methods. `onSubSessionManagerHandle` runs when the user gains the subsession manager privilege. `onSubSessionParticipantHandle` covers both directions: it runs when the user gains subsession participant privileges and when the user loses them.

**Membership and messages.** An update to a subsession's users triggers `onSubSessionUsersUpdate`, which receives an `ISubSessionKit*`. A broadcast message received from the main session triggers `onBroadcastMessageFromMainSession`, which carries two strings, `sMessage` and `sUserName`.

**Help requests.** When a help request comes in from a subsession, `onSubSessionUserHelpRequest` is called with a handler pointer. The result of a help request arrives through a separate method, `onSubSessionUserHelpRequestResult`.

The signatures, excerpted from a delegate class, are these:

```cpp
void onSubSessionManagerHandle(IZoomVideoSDKSubSessionManager* pManager) override {}
void onSubSessionParticipantHandle(IZoomVideoSDKSubSessionParticipant* pParticipant) override {}

void onSubSessionUsersUpdate(ISubSessionKit* pSubSessionKit) override {}
void onBroadcastMessageFromMainSession(const zchar_t* sMessage,
                                       const zchar_t* sUserName) override {}

void onSubSessionUserHelpRequest(ISubSessionUserHelpRequestHandler* pHandler) override {}
void onSubSessionUserHelpRequestResult(ZoomVideoSDKUserHelpRequestResult eResult) override {}
```

An app with no breakout rooms still needs these overrides, because the reference requires all 80+ delegate methods to be implemented, even if empty.